**Version history of Claude Code's `working directory no longer exists` message**

The message `working directory no longer exists or is not accessible` covers a background session whose directory is removed during startup, and its behavior changed twice. Before Claude Code v2.1.257, such a session seemed to start and then appeared in agent view as a failed row carrying that same reason. Before v2.1.281, the message was also shown when the directory had already been gone before you started the session. That second case now reports `could not be resolved on disk`.